Research, analysis, document creation and other multi-step tasks that involve no coding are the work Anthropic built Claude Cowork to handle. Writing, debugging and shipping code fall under software engineering, which is the purpose of Claude Code. Although their target work differs, they share a way of operating: the agentic approach that Claude Code takes is also the one used by Cowork.